The sprint board for a car-rental chatbot shows two cards: "move to Claude API version `2026-10-21`" this week, "fix whatever changed" next week. The team likes small deploys and means to ship each card separately.

These two cards belong in one release. Version `2026-10-21` has breaking changes. For example, a Messages API request that sends `temperature`, `top_p` or `top_k` returns a 400 error, even at the parameter's default value. A chatbot that still sends `temperature` would get that error between the two deploys.

The team switches versions, by upgrading the SDK or setting the `anthropic-version` header, then goes through the breaking changes and updates the code for each one that affects the chatbot. It also makes the code changes that the new SDK or CLI version needs. The integration is tested against `2026-10-21`, and the upgrade and fixes go out together.